**Q: New to Claude Code here. Is there some way to tell how well prompt caching is working for the session I'm in?**

Run `/cost`. Claude Code 2.1.251 added a per-session prompt-cache line to that command. The line reports four things: the hit ratio, the misses, the tokens re-cached, and whether the cache is warm or cold.

```
/cost
```

If you write status line scripts, the same version added a matching `prompt_cache` object for them. That gives you two routes to the session's prompt-cache information in Claude Code 2.1.251: the line in the `/cost` output, and the `prompt_cache` object that a status line script can read.